Zoom Meeting SDK Component View is the recommended choice in four situations, according to the "Custom Meeting UI (Web)" guide in the partner-built Zoom plugin for Claude. The app must join a real Zoom meeting. The meeting should render inside the page's own layout. Custom placement and styling are needed around the Zoom meeting UI. Zoom meeting semantics, such as real meeting join/start behavior, are still wanted.